Before approving an AI vulnerability scanner for pull requests, a security architect named Daniel asks what it can reach while it runs, and whether anything it reads can get out.

A scan by the Claude Security GitHub Action runs in a sandbox. Inside it there is no network and no `sudo`, and the scan does not have the job's token. It can spend the model credential, the key or token that pays for model requests, but it does not hold that credential.

The sandbox does not seal in everything. What the scan reads can leave by two routes: a model request, or the review. Daniel's assessment should therefore treat any file the scan can read as content that may leave the runner by those routes, even though the sandbox has no network.